A cost accountant expects to be asked how the plant values scrapped parts alongside the confidential rates, and notices the question is handled differently. In the Claude for Manufacturing plugin's `onboarding` skill, scrap costing basis is internal-only but not confidential in the same way, since it already sits in the ERP. When the NetSuite connector is live, Claude reads it directly from there at this point in the interview. "Standard cost from NetSuite" is a method, not a rate, and the connector is the source of truth for which method the plant actually uses.

Infor M3 does not give standard cost to this plugin. With M3, or wherever NetSuite isn't connected, Claude asks for the basis as a plain, non-sensitive config value and records which source supplied it.